Estimating the cost of an agent's status notes from the words on screen leaves part of the charge out. On a supported model such as Claude Sonnet 5.5, the visible text is a summary of a fuller note, and billing follows the full-length note. The same charge applies when the block comes back empty, which is the default, or when the interface drops it. These notes are progress updates, counted as output tokens. Their display setting is in beta and exists only on the Messages API.